A sales manager at a logistics firm is judged on how many first meetings her reps put on the calendar each month. Before she asks the team to let software draft their emails, she wants evidence that it produces more calls with prospects.

Anthropic's customer story about Apollo, the sales engagement platform, gives one figure in two forms. It reports a 35% boost in meeting bookings when customers use Claude-powered messaging. Tyler Phillips, AI Product Lead at Apollo, stated it as a ratio: "Sales reps using Claude power-up messaging book 1.35x more meetings than reps using traditional email methods." The comparison is between Apollo reps who use the Claude-powered messaging and reps who use traditional email methods, and the ratio is as Apollo's Phillips reported it.